GSI1, GSI2 and GSI3 are the three DynamoDB global secondary indexes defined in the Canopy build plan, part of Anthropic's archived `riv2025-long-horizon-coding-agent-demo` repository. GSI1 serves queries by project and status, GSI2 serves queries by assignee, and GSI3 serves queries by sprint. With PK as the partition key and SK as the sort key, their keys are:

```
GSI1: PK=projectId, SK=status#sortOrder
GSI2: PK=assigneeId, SK=updatedAt
GSI3: PK=sprintId, SK=sortOrder
```